**Fixing the profile's connection isn't enough during a bootstrap outage**

With the company's settings service offline, systems administrator Greg updates every device profile to name the right inference connection. Claude Desktop still won't let anyone start a session.

These devices are waiting for a valid connection from the bootstrap server, the HTTPS endpoint that returns each user's configuration. Claude Desktop 20.24353.0 or later does this when the device's connection differs from the one that the server last named. Greg must also set `bootstrapEnabled` to `false`.

The app then uses the settings in the profile. The server's settings, including restrictions and OpenTelemetry export, apply only if he copies them into the profile, and he has to deploy all of the profile changes together. Retention periods must stay out, because they can delete idle sessions irrecoverably. Organizations that use the Enterprise Admin Console under HIPAA should wait for the outage to end instead.